A request for a local session's transcript through the Compliance API sometimes fails because the content cannot be served at that moment. Local sessions are the ones that run on users' machines. Such failures usually clear, so a client repeats the call with exponential backoff and does not move its `page` cursor forward, given that no data arrived. The response that calls for this handling has status 503, type `overloaded_error`, and the following text:

```text
Captured content is temporarily unavailable. Try again shortly.
```